# Plan review: limiting Claude artifact templates to one department

An admin on a Claude Enterprise plan drafted a rollout so that only the brand team would work with the Design template. The reviewer's comments follow each proposal.

**Proposal 1: leave Design off for the organization and grant it in the brand team's custom role.**
This won't work. The organization setting must be on before custom roles can control per-user access, even when only some users need the feature. With it off, nobody can use it, whatever their role. Turn it on in Organization settings > Artifacts, then narrow access with roles.

**Proposal 2: use one switch for all templates.**
Finer control is available. Each template has its own capability, so Design, Docs, Slides, and the others can go to different departments.

**Proposal 3: assume the Design capability also covers claude.ai/design.**
It doesn't. Standalone Claude Design has a separate capability, Claude Design [standalone].

**Proposal 4: let only the brand team create design systems.**
Approved. In each role's Capabilities tab, turn Design systems, under Artifacts, on or off.

**Proposal 5: give two leads Claude Design Admin from the same tab.**
That permission lives elsewhere, and it applies only to the standalone app. In Organization settings > Roles, create or edit a custom role, open "Admin permissions," and set Claude Design Admin, under Product admin, to "Can manage." Assign the role to a group, whose users inherit the permission, and set each lead's role to "Custom."